**Q: I'm fairly new to self-hosted environments on the Claude API, and I'm trying to picture the flow. I thought work only shows up when someone starts a fresh session and then gets pushed to my worker. Is that right?**

Both parts need adjusting. A work item, the unit of work in a self-hosted environment, is queued in two situations: when a session is created, and when a long-dormant session receives new messages. An old session can therefore produce new work too.

As for delivery, the environment worker polls for work to execute in a self-hosted sandbox. To inspect one of these items, call the beta Get Work Item endpoint, `GET /v1/environments/{environment_id}/work/{work_id}`, which returns it as a `BetaSelfHostedWork` object.